Sometimes one tool from an MCP connector server should be switched on or off during a Claude Messages API conversation, and sometimes all of that server's tools should. Mid-conversation tool changes (beta, enabled by a beta header) cover both through the `tool` field of `tool_addition` and `tool_removal` blocks. Singling out one tool takes both `server_name` and `name`, in an `mcp_tool_reference`. Covering the entire toolset takes just `server_name`, as below, in an `mcp_toolset_reference`.

```json
{
  "type": "tool_addition",
  "tool": {"type": "mcp_toolset_reference", "server_name": "calendar"}
}
```